# Worked example: reading one domain's history in the compliance feed

Suppose the Compliance API endpoint `GET /v1/compliance/activities` returns these Claude directory activities for `example.com`, arranged here from oldest to newest.

| # | `type` | `result` | `proven_after_check` |
|---|---|---|---|
| 1 | `claude_directory_domain_added` | | |
| 2 | `claude_directory_domain_checked` | `not_proven` | `false` |
| 3 | `claude_directory_domain_removed` | | |
| 4 | `claude_directory_domain_added` | | |
| 5 | `claude_directory_domain_checked` | `proven` | `true` |
| 6 | `claude_directory_domain_checked` | `could_not_check` | `true` |

**Row 1.** The organization added a name that it intends to prove it controls. The `domain` field holds `example.com`, and the name has no connection to the organization's list of email domains.

**Row 2.** DNS answered usably, but the TXT record that proves control was not in the answer.

**Rows 3 and 4.** A removal normally records that the organization removed a name it had added. It is also recorded when an organization adds again a name it did not prove in the time allowed. In that case the name is removed and added anew, and a `claude_directory_domain_added` record for the same name is created just after the removal. This pair fits that pattern.

**Row 5.** The check found the DNS TXT record.

**Row 6.** The check received no usable answer from the domain's DNS, which tells nothing about who controls the name. The domain is still proven, because a name proved by an earlier check can keep that state when a later check does not find the proof. `proven_after_check` is optional and may be null, and `result` can also be `unspecified`.